**Pinning Claude Opus 4.7 settings with Python tests**

A short pytest file keeps a team's own settings for Claude Opus 4.7 from drifting. The module `settings` below is application code, not part of an SDK.

```python
import settings

def test_shared_model_id():
    for platform in [
        "Claude API",
        "Claude Platform on AWS",
        "Microsoft Foundry",
        "Claude Models on Google Cloud (Google managed)",
        "Claude Models on Google Cloud (Anthropic managed)",
    ]:
        assert settings.MODEL_IDS[platform] == "claude-opus-4-7"

def test_bedrock_model_ids():
    ids = settings.MODEL_IDS
    assert ids["Amazon Bedrock"] == "anthropic.claude-opus-4-7"
    assert ids["Amazon Bedrock (bedrock-runtime)"] == "global.anthropic.claude-opus-4-7"

def test_modalities():
    assert settings.INPUT_TYPES <= {"text", "image"}
    assert settings.OUTPUT_TYPES == {"text"}
```

The two ID tests reflect how the seven platforms split. Five take the bare string. Both Amazon Bedrock platforms add a prefix, and the prefixes differ. Claude Platform on AWS belongs with the five, despite the AWS name.

The modality test records that Claude Opus 4.7 reads text and images and writes only text. A companion test should hold requested output to 128K tokens, the ceiling for a synchronous Messages API call, and keep requests within the 1M-token context window.

Two dates deserve comments in the settings module. The first is January 2026, which serves as the training data cutoff for Claude Opus 4.7 and also as its reliable knowledge cutoff, the point up to which its knowledge is most extensive and reliable. Evaluation questions can be tagged as falling before or after that month.

The second is April 16, 2027, the earliest that the model can be retired. Claude Opus 4.7 shipped on April 16, 2026 and is listed as "Active (legacy)": it can still be called, but Anthropic suggests considering a move to Claude Opus 5.6, the current Opus model. A migration would change the IDs that these tests assert.